**The agent I'm shipping can run deploy scripts through bash. If I switch it to `auto`, will anyone see a risky command before it executes?**

Not necessarily. In Claude Managed Agents (beta), the `auto` permission policy has the server allow, deny, or pause each call, and a call it allows runs with no person looking at it. Whatever that call changes might be impossible to undo. When a human has to review a tool's calls first, give that tool `always_ask`, which holds every call until you approve it. This Python toolset entry, placed in the agent's `tools` list, keeps `auto` for everything else:

```python
{
    "type": "agent_toolset_20260401",
    "default_config": {"permission_policy": {"type": "auto"}},
    "configs": [
        {"name": "bash", "permission_policy": {"type": "always_ask"}},
    ],
}
```